Claude Sonnet 5's user-facing progress updates, the status messages it writes during long agentic work, can be shaped through the prompt. If their length or their contents are poorly calibrated for a given product, the developer should do two things: describe explicitly what an update ought to look like, and include examples of it. Both the description and the examples belong in the prompt sent to Claude Sonnet 5.